The retention period in Enterprise Frontier Safeguards (EFS), a beta feature from Anthropic, is the limited number of days that Sealed Safety Data stays in a customer's own bucket. Sealed Safety Data consists of prompts, responses, and model reasoning, encrypted in Anthropic's format. The count starts when the customer sends the request. On Claude Platform, Claude Platform on AWS, and Claude Models on Google Cloud (Anthropic managed), the period lasts up to 28 days.